**My plan: install the offline Claude Desktop `.deb` on our Linux devices, then export a config from the app, hand-edit it and push it out. Sound right?**

Change two parts of that plan. First, the order: deliver your Claude Desktop on third-party (3P) configuration to the Linux devices before you install the offline package. If you want to stop the app from contacting Anthropic, that configuration also needs the keys that turn off connections to Anthropic.

Second, skip the hand edit. When you build the configuration in the in-app configuration window, change those settings in the window and export the file afterward. The app can ignore the settings in an exported file that was edited, so keys that you add by hand may not take effect.